**Matching every mod on both sides of Claude Code v2.1.323**

A mod that must react to all other mods on older and newer Claude Code versions cannot rely on `{ plugin: '*' }`, which needs v2.1.323 or later and left hooks not running on earlier releases. Those releases ran a hook for every mod when `plugin` was absent. Two forms work across the change. For `ui.focus` and `ui.render`, use `on('ui.*', hook)` and test the event's name in `next.event`. For `ui.press`, `ui.input`, and `ui.select`, use the regular expression matcher `{ plugin: /./ }`.

```javascript
on('ui.*', async ($, e, next) => {
  if (next.event !== 'ui.focus') return next(e)
  // ui.focus work for every mod
  return next(e)
})
```